The only IT person at a community theater wants to protect its ticketing web app with CrowdSec, but he has no time to memorize commands. He asks how he is supposed to tell Claude what to do.

With the CrowdSec skill from the Claude marketplace, the user simply describes the need in natural language. The listing suggests these prompts:

- "Install CrowdSec and set up the nginx bouncer"
- "Enroll my Kubernetes cluster in the CrowdSec Console"
- "Enable the WAF/AppSec component for my web app"
- "Why isn't CrowdSec detecting SSH brute-force attacks?"
- "Migrate my fail2ban setup to CrowdSec"
- "Check CrowdSec health and show me current metrics"

The third prompt fits his ticketing app, since a WAF is a web application firewall. According to the listing, the skill routes each request to the right operational workflow.